Lenient Mode is the default policy in `rubric.md`, the decision rubric of the Prior Authorization Review Skill in Anthropic's anthropics/healthcare GitHub repository. Its goal is stated in two sentences: "Request additional information instead of denying. Only approve when clearly supported." The skill helps health insurance payers review prior authorization requests and produces draft recommendations for human review. Its README matches this policy, noting that in default mode the AI recommends APPROVE or PEND only and never recommends DENY, and that the decision logic is configurable in `rubric.md`.